A Salesforce administrator is helping her sales team test a deal-impact report and wants to know what Claude checks before touching any numbers. In the roi-attribution skill of the Common Room plugin, finding the outcome data begins with `commonroom_get_catalog`.

That response is large, so the skill extracts only a few `objectTypeId` values, which look like `cot_…`: the one for the Opportunity object ("CRM Opportunity records"), the one for the Account ("CRM Account records") and that of any "Opportunity Contact Role" junction. Event or Task objects, if present, are treated as meeting candidates. If the catalog contains no Opportunity object, the skill stops there, because that absence means Salesforce opportunities aren't mapped.